`client.post()` with a raw payload needs two edits in the move from 0.x to 1.x of the `anthropic` Python SDK. The bytes shift from `body=` to `content=`, because 1.x always JSON-serialises `body=`. The type given to `cast_to` shifts from `httpx.Response` to `httpx2.Response`, since the SDK's HTTP layer is now `httpx2`, the maintained fork of `httpx`.

```python
# 0.x
client.post("/v1/example", body=b"raw payload", cast_to=httpx.Response)

# 1.x
client.post("/v1/example", content=b"raw payload", cast_to=httpx2.Response)
```